A length limit error in Claude means a message exceeds the maximum input length allowed. On paid plans with code execution enabled it is rare, but it can still occur, for example with a very large first message. There are four ways to handle it: break the content into smaller chunks and process them separately, summarize or extract key sections before sending, use Claude to first identify the most relevant portions, or start a new conversation.